**Decision guide: does the `agents` quickstart fit the job?**

The `agents` project lives in Claude Quickstarts (anthropics/claude-quickstarts on GitHub) and implements LLM agents on the Claude API in minimal form. These questions help a developer decide how to use it.

**Are you looking for an SDK?** This project is not one. Its README says so in capital letters and calls it a reference implementation of key concepts, written for educational purposes.

**Do you need production features out of the box?** The project deliberately lacks them. Its core logic is less than 300 lines of code, and the README describes the implementation as not prescriptive.

**Is your stack something other than Python?** The README encourages developers to carry the patterns over to their own language and production stack, and it points to Claude Code as a tool that can help with the work.

**Do you want a starting point to extend?** That is the intended use. In the README's words, "We remain deliberately unopinionated - this backbone simply gets you started with fundamentals." It names three directions to take from there: adding domain-specific tools, optimizing performance, and implementing custom response handling.

**Can your environment run it as written?** Four requirements apply:

- Python 3.10+
- a Claude API key in the `ANTHROPIC_API_KEY` environment variable
- the `anthropic` Python library, 2.0 or later
- the `mcp` Python library, 2.0 or later

A developer who meets these four can run the code directly, and one who works in another language can read it as a pattern to translate.